To change one rate limit on one workspace from Rust, the Anthropic Rust SDK posts to `/v1/organizations/workspaces/{workspace_id}/rate_limits/{rate_limit_id}` and gives back a `BetaWorkspaceRateLimit`. The method that does this is `update`, which takes `RateLimitUpdateParams`. Viewing the workspace's limits is a `GET` to `/v1/organizations/workspaces/{workspace_id}/rate_limits`, made by `list` with `RateLimitListParams` and answered with `Page<BetaWorkspaceRateLimit>`. Both are beta methods, and they are the only two on `client.beta().organization().workspaces().rate_limits()`.

```rust
// update_params: RateLimitUpdateParams -> BetaWorkspaceRateLimit
client.beta().organization().workspaces().rate_limits().update(update_params).await
```